**Q: I believe the TRES feedback skill carries a hand-maintained list of the plugin's skills. True?**

True. The `tres-request-skill-update` skill in the TRES Finance plugin for Claude Code contains a "Known skills" table with 17 entries, each giving a skill name and a short description. The feedback skill lists itself as the last entry, described as "This feedback skill". The table appears in Step 2, where Claude is told to identify which skill or MCP tool a piece of feedback is about. Below it is a maintainer note: "update this table when new skills are added to the plugin."